**Permission endpoints in the Google Drive API v3**

`POST /files/{fileId}/permissions` creates a permission on a file. Its body has this shape:

```
{type, role, emailAddress | domain}
```

It accepts the params `sendNotificationEmail`, `emailMessage`, `transferOwnership`, `moveToNewOwnersRoot` and `supportsAllDrives`. An existing permission lives at `/files/{fileId}/permissions/{permissionId}`, where `GET` reads it, `PATCH` with body `{role}` changes its role, and `DELETE` revokes it. The `removeExpiration` param clears an expiry. These details come from the google-drive-api skill in Anthropic's claude-tag-plugins repository.